A few developers at a game studio have been using an AI coding agent on their own, and the studio's technical lead is now planning to make it the standard for every team. He has set aside most of his planning time for the software itself and wonders whether that is where the difficulty will lie.

The description of Fiona Fung's Code with Claude session on running an AI-native engineering organization argues otherwise. Its claim applies to the point when agentic coding "goes from individual tool to org-wide default," which is the step the studio is about to take. At that point, it says, "the tool isn't the hard part...your processes are." Fung, Director of Engineering for Claude Code, walks through what broke at Anthropic: review, ownership and hiring. If the lead accepts the argument, more of his planning time belongs with how the studio's teams work.